Priya, a platform engineer, asks Claude in a Slack thread to list objects in an AWS bucket and gets a 403 back. She assumes the sign-in between Claude and AWS is broken and starts rereading the role's trust policy.

Her setup is Claude Tag's federated agent access, where Claude exchanges an identity token for a cloud credential and calls the API with it. The wording of the error tells her where to look. When the 403 from an AWS or Google API carries the provider's own error body, rather than a reason beginning "request blocked", the token exchange worked and the API itself refused the call. Typical reasons are a missing IAM permission on the role or identity, a Google API that needs an OAuth scope of its own, or a VPC Service Controls perimeter. Since Priya's call went to AWS, she starts with the role's permissions.